**Q: I inherited an MCP tunnel in our Claude Enterprise organization and want to swap its token, but its page in claude.ai has no Connect tokens section. What am I looking at?**

That is a research preview tunnel. Any one of three signs on the tunnel's page in claude.ai identifies one:

- a **Beta** badge
- **Beta token** shown on the page
- no **Connect tokens** section

For such a tunnel, read "Upgrading from research preview" before you try to replace the connect token, which is the credential that the tunnel client reads when it starts. The exception is a leak: if the token was exposed, follow the procedure for responding to a leaked credential, research preview tunnel or not.